**A helper that should stop and ask**

Owen is a freelance web developer who wants his Claude Code subagent to pause and ask him which layout a client prefers. He lists `AskUserQuestion` in the subagent's `tools` field, but the subagent doesn't get the tool.

Claude Code removes a set of tools from every subagent other than a fork, even when the `tools` field names them:

- `AskUserQuestion`
- `CodeHost`
- `EndConversation`, which can end only the main conversation
- `EnterPlanMode`
- `propose_skills`
- `ScheduleWakeup`
- `WaitForMcpServers`
- `Workflow`

The removal applies in the foreground as well as the background, so changing where the subagent runs won't bring `AskUserQuestion` back. Forks skip this filter and receive their parent conversation's exact tool pool. Owen settles the layout question in the main conversation first and then has Claude delegate the work with the answer included.